The email-sequence skill in Anthropic's Marketing plugin, published in the anthropics/knowledge-work-plugins repository, includes a performance benchmarks step. It tells Claude to give expected benchmarks based on the sequence type so the user can set targets. The skill's benchmark table has four metrics (open rate, click-through rate, conversion rate and unsubscribe rate) and four sequence types (onboarding, lead nurture, re-engagement and win-back). If the user has supplied industry and audience context, Claude is told to adjust the benchmarks to fit it.